**Certificate renewal on the first host of an MCP tunnel**

The first host, meaning the Docker Compose host set up first for a Claude Enterprise MCP tunnel, is the only one that renews the server certificate when setup issued that certificate. Renewal happens about every 60 days. Added hosts hold copies, so each new certificate must be copied to them. Requests fail when a copy expires, which is the reason to alert on each host's certificate expiry date.